An admin who wonders whether compliance keys will stop working when Standard and Premium seats are retired can expect them to carry on. Anthropic's conversion of an organization to the single Claude Enterprise seat leaves every existing key functional and leaves the organization's access in place. This continuity applies to the Compliance API on Claude Enterprise, even though users may be unable to access Claude itself during the transition.